**Four problems a batched event request would create**

Suppose one request held multiple event subscriptions. The protocol would have to say what happens when two entries share an ID, and how an error finds the entry that caused it. It would need a result format for some entries succeeding while others fail, and a way to merge differing `nextPollMs` values. To sidestep all four issues, SEP-3415, the Model Context Protocol (MCP) Events proposal from 2026-10-05, limits `events/poll` and `events/stream` to one subscription each.